**How `allowedMcpServers` entries expand variables**

`allowedMcpServers`, Claude Code's MCP allowlist, fills `${VAR}` references in its `serverCommand` and `serverUrl` entries from two places: the environment Claude Code started with and `env` values from managed settings. URL entries carry an additional rule. If expanding a variable would change the entry's scheme, host, or path scope, Claude Code ignores that entry. Both the choice of environment and the rule about ignored entries require Claude Code v2.1.219 or later.